**Why a mixed built-in entry is rejected in Claude Desktop on 3P**

A `managedMcpServers` entry that selects a bundled MCP server and also carries `url`, `transport`, `command`, or any other remote or stdio field gets rejected by Claude Desktop on third-party (3P) deployments. Those fields belong to remote and stdio entries. A built-in entry leaves them out and identifies the server that ships in the app by name instead, as in this field for Microsoft 365:

```json
"server": "microsoft365"
```

That naming field is `server`, and it replaces the remote and stdio fields.